When a Claude Code feature is missing or behaves in an unexpected way, the provider that Claude Code is routed through can be the cause. One such provider is Claude Platform on AWS, where certain Claude Code features work differently and certain ones are not available at all. Two references cover the differences: Claude Code's feature availability matrix and its list of features that need feature-flag fetching. Check both when planning to run Claude Code through this AWS-authenticated, Anthropic-operated service.